**Q: Checking before I upload: nothing Claude for Manufacturing reads from my files gets saved to the plant profile until I approve it?**

Correct. In the plugin's `onboarding` skill, nothing mined from a file is acted on before your yes at Step 11. Mining counts as reading only, and the profile is written once, after approval. The setup summary then gives one line per file saying what it was identified as, which step it fed and what it supplied. The skill's example is "`Fairview shifts 2026.pdf` — shift calendar; supplied the three shift start times (confirmed)." A file that could not be identified is listed as unidentified.